Another project on Jamal's laptop already occupies port 3000. He is a QA engineer trying out his team's dice server, and his idea is to wrap the startup line in `try`/`catch` to detect the clash.

The JavaScript MCP Apps quickstart server (an MCP server with an MCP App, meaning interactive UI for a Claude conversation) handles this differently, because Express 5 reports a taken port to the `app.listen` callback instead of throwing. The callback therefore checks `err`:

```js
import { createMcpExpressApp } from '@modelcontextprotocol/sdk/server/express.js';

const app = createMcpExpressApp();
const PORT = Number(process.env.PORT ?? 3000);
app.listen(PORT, '127.0.0.1', (err) => {
  if (err) { console.error(`failed to listen on ${PORT}: ${err.message}`); process.exit(1); }
  console.log(`quickstart-server listening on http://localhost:${PORT}/mcp`);
});
```

`createMcpExpressApp()` returns an Express app with JSON parsing and localhost protection built in. The server listens on `127.0.0.1`, using port 3000 by default, so Jamal sets the `PORT` environment variable to a free port.